**Q: Files changed inside a folder that we set to read-only for Claude Desktop SSH sessions. I thought that was impossible. What could have done it?**

Setting `mode` to `ro` on an `allowedWorkspaceFolders` entry adds Claude Code permission rules, which several programs fall outside. Programs such as these can still change the folder:

* Shell commands on a host where Claude Code's sandbox doesn't run
* MCP servers on the host
* Hooks from Claude Code's configuration on the host, and the hooks of plugins that Claude Desktop copied there
* Mods in plugins installed on the host
* The session's terminal, including commands that Claude runs there
* Claude Desktop and Claude Code, which can create git worktrees inside the folder

Use the host's file permissions to keep the SSH user from writing there.